**Q: I asked Claude for a poster in Claude Desktop (Claude for Government), and now it's asking me something instead of showing the poster. What am I supposed to do?**

Claude is asking for your go-ahead. With Design and Slides, the beta feature that makes designs and slide decks in Claude Desktop for Claude for Government, Claude may ask to create a design or deck, or to save a change to an existing one. Click **Create** when it asks to make a new one, such as your poster. Click **Update** when it asks to save a change, for example after you request a different headline. The feature requires Claude Desktop 6.6395.0 or later and must be turned on by your administrators.